Keeping protected health information (PHI) out of a Slack workstream can follow from the kind of question asked in it. At Medallion, the questions are about how payers' rules and processes work, and none are about an individual patient or provider. Anthropic's September 14, 2026 article "How healthcare organizations use Claude Tag" calls this operating at the policy level, and it is the level at which Medallion uses Claude Tag (beta).